# How to update your Claude Code telemetry for the December 10 and 11, 2026 releases

Claude Code can export OpenTelemetry data, including trace spans. Work through these steps after moving to version 2.1.346.

1. **Review anything that counts errors.** Version 2.1.346 (December 11, 2026) gave failed turns the status error. Check each dashboard and alert that counts this status. The release also put `error.type`, request settings and tool names on spans.

2. **Decide whether traces should hold system prompts.** The same version added `OTEL_LOG_SYSTEM_PROMPTS`. It is off by default. Once on, it places custom and appended system prompts on trace spans in terminal and SDK sessions.

3. **Note the wider output of `OTEL_LOG_TOOL_DETAILS`.** From 2.1.346 it also writes to trace spans the names of the tools that were offered to the model.

4. **Group by one model name.** Version 2.1.345 (December 10, 2026) added `canonical_model`, which names a model identically on every provider. That release also added the cost and context window size of each request, plus an event for plugins that don't load.

5. **Check your LLM gateway, if you use one.** Version 2.1.346 added `cc_entrypoint` to `metadata.user_id` in requests that pass through an LLM gateway. Its value is the name of the Claude Code app in use. To leave it out, set this variable:

```bash
export CLAUDE_CODE_ATTRIBUTION_HEADER=0
```

Step 1 is the most likely to affect existing monitoring, because it changes a status that alerts may already count.